The founder of a small design studio has a meeting with an investor tomorrow. She expects four questions: where the business stands overall, how much cash it holds, whether it is making money, and which clients bring in the most.

The Xero plugin for Claude has a tool named for each of these. Its list includes `get_financial_position`, `get_cash_position`, `get_profit_and_loss` and `get_top_customers_by_revenue`. These line up with what the marketplace listing says a user can check directly from Claude: P&L (profit and loss), cash position and top customers. With the plugin added, she can ask Claude these questions about her Xero account while preparing. The listing says that the summaries are real-time and accept flexible date ranges, so she can ask about the last quarter or the whole year.